# `allowedPluginMarketplaces` left Beta

`allowedPluginMarketplaces` is the Claude Desktop managed configuration key for the plugin marketplaces that an administrator allows. It carried a Beta marking until Claude Desktop v1.40609.0, released on 2026-08-27, removed that label. The removal applied to this key specifically: the same release introduced `sshHostAllowlist`, the SSH host allowlist, and marked that new key as Beta.